**dpa-review inside an active matter**

The `dpa-review` skill in Anthropic's privacy-legal plugin changes where it reads and writes when matter workspaces are enabled. It loads the active matter's `matter.md` for matter-specific context and overrides, and it writes outputs to the matter folder:

```
~/.claude/plugins/config/claude-for-legal/privacy-legal/matters/<matter-slug>/
```

The skill also sets a boundary between matters. It tells Claude never to read another matter's files unless `Cross-matter context` is `on`.